**Having the agent keep revising until the work measures up**

*I have a rubric for what a good migration plan looks like: covers rollback, lists dependencies, and so on. I don't know the terminology, but can a Claude Managed Agents session be told to keep working against that rather than answering once?*

The event you want is `user.define_outcome`. Sending it to a session starts a rubric-graded iterate loop, in which the session iterates on its work while being graded against a rubric. It travels the same way as other application-sent events, through `POST /v1/sessions/{id}/events`. It is a separate event type from `user.message`, which is the event for sending an ordinary user message.